To stop one busy repository from consuming the whole budget, an admin can cap spending by the month for each repository. The cap is optional and takes one of two forms: a default for every repository, or a limit on a single one. Claude Code 2.1.354 added these limits, which are found in the Code Review admin settings.